**Sending work to Claude Code from a phone**

Sending work from your phone is done with Claude Code on mobile. The Claude Desktop app's Dispatch feature is not the route for this, because it has been retired. If you still have memory and chats there that you want to keep, the help article at https://support.claude.com/en/articles/13947068 covers saving them from Dispatch.